# Worked example: one task from creation to removal

This example follows the four Task tools of the TypeScript Agent SDK through a small refactoring job. It assumes Claude Sonnet 4.6 on SDK v0.3.268 or later (Claude Code v2.1.268 or later). In those versions the tools are available by default on that model, on Claude Opus 4.7, on Claude Haiku 4.5 and on earlier models, and all other models require an opt-in. `CLAUDE_CODE_ENABLE_TASKS=0` is not set, since it would replace these tools with `TodoWrite`.

**Create.** A `TaskCreate` call makes exactly one task. The strings `subject` and `description` must be present. This input also fills the two optional fields, `activeForm` and `metadata`, the latter typed `Record<string, unknown>`.

```typescript
const create = {
  subject: "Split parser module",
  description: "Move the tokenizer into its own file",
  activeForm: "Splitting parser module",
  metadata: { area: "parser" },
};
```

The call returns the task's assigned ID, written below as `"<task-id>"`.

**Patch.** `TaskUpdate` changes one task and requires only `taskId`. Its optional fields are `status`, `subject`, `description`, `activeForm`, `owner`, `metadata`, and the string arrays `addBlocks` and `addBlockedBy`.

```typescript
const start = { taskId: "<task-id>", status: "in_progress" };
```

**Inspect.** `TaskGet` with `{ taskId: "<task-id>" }` returns the full details of that task. An ID that isn't found yields `null`, so code reading the result has to handle that case. `TaskList` takes `{}` and returns a snapshot of every task in the current list.

**Finish or remove.** The `status` field accepts `"pending"`, `"in_progress"`, `"completed"` and `"deleted"`. Finished work gets `"completed"`. A task that should disappear gets the fourth value:

```typescript
const remove = { taskId: "<task-id>", status: "deleted" };
```